`suspicious` and `errors` are the two optional `Variant` fields that produce WARNING badges in a hillclimb eval report. A `Variant` is one compared version in the hillclimb/v2 `state.json`. Setting `suspicious`, typed `{ note: string }`, makes the renderer show a WARNING badge with a tooltip. Setting `errors` yields a "WARNING N not scored" badge, and the attempts it covers are never counted in the means.

```json
{ "id": "v2", "suspicious": { "note": "Check these results by hand" } }
```